**What `transform_schema()` does to unsupported constraints**

Python's `anthropic` package includes `transform_schema()`, which takes JSON schema constraints that the Claude API doesn't support, such as `minimum`, and relocates them into field descriptions. Run a schema through it before sending a structured outputs request, the kind that makes Claude's response follow a schema. The result can be edited if needed.

```python
from anthropic import transform_schema

schema = transform_schema({
    "type": "object",
    "properties": {"seats": {"type": "integer", "minimum": 1}},
    "required": ["seats"],
    "additionalProperties": False,
})
```